**Deploying `managed-settings.json` for Claude Code**

`managed-settings.json` carries endpoint-managed settings, meaning Claude Code policy that IT deploys directly to devices. An MDM (mobile device management) or configuration tool such as Intune, Jamf, SCCM or Puppet pushes it to all developer machines, and OS-level permissions should protect it from modification by end users. In a Claude Enterprise organization, server-managed settings from the admin console are checked first; if they deliver any keys, the file is ignored entirely. Its locations are:

```text
macOS:   /Library/Application Support/ClaudeCode/managed-settings.json
Linux:   /etc/claude-code/managed-settings.json
Windows: C:\Program Files\ClaudeCode\managed-settings.json
```